`engagementId` is the key by which a Zoom Contact Center app running in the Zoom client keeps its state, according to the Contact Center Integration guide in the partner-built Zoom plugin for Claude. For this surface the guide's instruction is to use engagement APIs and events, with state organized by that identifier. The advice is given specifically for the in-client app, one of three surfaces the guide describes.